**Download Code Artifact Version Content**

Download Code Artifact Version Content is a Claude Compliance API endpoint that streams the content of one version of an Artifact as the response body. The body is sent in chunks, and the response has no `Content-Length`.

```
GET /v1/compliance/apps/code/artifacts/{artifact_id}/versions/{version_id}
```

Two path parameters are involved: `artifact_id` names the Artifact, and `version_id` names the version whose content is streamed.